**Q: If the grant-rfp-writer skill leaves placeholders in my draft, I take it something stops them from being submitted by accident?**

Correct. The grant-rfp-writer skill in Anthropic's Small Business plugin uses gap markers, notes such as `[NEEDS RAY]` that flag a missing number, reference, or credential. Its rule is "Never let a placeholder ship." The pre-submission check greps (runs a text search) for every marker and blocks on any that remain.

The skill prefers a marker to a guess. Its drafting reference holds that a gap the owner fills in five minutes beats an invented figure that survives into three future proposals because it was already written down and looked authoritative.